**Which IDs go in the path when retrieving a memory version?**

*I'm confused. I've got a `mem_...` ID for my memory. Do I put that in the URL to get a version on Amazon Bedrock?*

No, the memory's own ID is not one of the path parameters. In the beta Claude API on Amazon Bedrock, Retrieve a Memory Version takes two strings in its path:

- `memory_store_id`: the ID of the memory store that holds the version, in the form `memstore_...`.
- `memory_version_id`: the ID of the version that you want, in the form `memver_...`.

They fill in this route:

```
GET /anthropic/v1/memory_stores/{memory_store_id}/memory_versions/{memory_version_id}
```

A `mem_...` value does appear in the example response, in the `memory_id` field, but the request identifies the version by store ID and version ID.